A missing `anthropic-version` header is not handled uniformly by Anthropic's Compliance API. One group of endpoints refuses the request with a 400 `invalid_request_error`; the remaining endpoints accept it and process it as version `2023-06-01`. Because of that split, include the header on every request so that identical code runs against any endpoint:

```bash
curl --fail-with-body -sS \
  "https://api.anthropic.com/v1/compliance/activities?limit=1" \
  -H "x-api-key: $ANTHROPIC_COMPLIANCE_ACCESS_KEY" \
  -H "anthropic-version: 2026-10-21"
```